The Perspective AI connector for Claude cannot be used without a Perspective AI account. Sign-in happens with OAuth. Once the user has signed in, Claude works inside the Perspective AI workspaces that the user already has access to, where it can design, launch and analyze AI-moderated customer interview studies.